**Small startup, tiny ticket history, and our product line keeps shifting. Surely automated classification has to wait until we have a big, stable dataset?**

That assumption fits traditional ML, which requires massive labeled datasets and becomes laborious and data-intensive to change once it is established. It doesn't carry over to Claude. Claude's pre-trained model can classify support tickets effectively with just a few dozen labeled examples, which significantly reduces data preparation time and cost.

The shifting product line is manageable too. When customer needs evolve and you add a new class or rewrite the definition of an existing one, Claude can adapt without extensive relabeling of training data. Limited labeled data and evolving categories are both indicators for choosing an LLM such as Claude over traditional ML.